**Questions and Answers: Retrieval for Consistent Claude Chatbots**

*When is retrieval the right consistency technique?*

Use it when a task needs consistent context, as chatbots and knowledge bases do. Retrieval here means grounding Claude's responses in a fixed information set.

*How should that information appear in the prompt?*

Structured XML is one pattern. Wrap everything in a `<kb>` block, give each article its own `<entry>`, and give each entry an `<id>`, a `<title>` and its `<content>`. Follow the block with an instruction to consult it before anything else:

```text
<kb>
  <entry>
    <id>1</id>
    <title>Book a meeting room</title>
    <content>1. Open the room calendar
2. Pick a free slot
3. Add attendees and confirm</content>
  </entry>
</kb>

When helping users, always check the knowledge base first.
```

*Can the reply show which entry it relied on?*

Add a fixed response format that has a slot for the entry:

```text
<response>
  <kb_entry>Knowledge base entry used</kb_entry>
  <answer>Your response</answer>
</response>
```

Anthropic's IT support example pairs this format with a two-entry knowledge base. In the sample reply, a question about working from home is labeled "2: Connect to VPN" in `<kb_entry>`, which is the entry's ID followed by its title, and the `<answer>` walks through that entry's steps.

*How can I check that Claude understands the setup?*

Ask it to write some test questions for itself and answer them using the knowledge base. The IT support prompt ends with that request. Its sample reply poses two user questions, one about a forgotten password and one about reaching internal resources from home, and answers each in the required format.